Context from one client matter must not leak into another, according to the corporate-legal plugin in Anthropic's claude-for-legal repository. Its `matter-workspace` skill backs this with a stated rule against reading across matters, and the rule has one exception. Reading across matters is allowed only when the practice-level CLAUDE.md, the plugin's practice profile, has `Cross-matter context` set to `on`.